**Q: The Claude model I wanted in Microsoft Foundry isn't offered with Azure hosting. If I switch to "Hosted on Anthropic", can I still choose US Data Zone Standard like my other deployments?**

You get the model but not that deployment type. "Hosted on Anthropic" covers all Claude models available on Microsoft Foundry, yet it supports only Global Standard. US Data Zone Standard is limited to deployments hosted on Azure, where only some Opus, Sonnet and Haiku models are offered. Anthropic hosting is recommended in two cases: your workload needs a model hosted only on Anthropic, such as Claude Opus 5.6, or it needs a feature available only when hosted on Anthropic. To keep US Data Zone Standard, choose a model hosted on Azure instead.